**Advantages of Summary Indexed Documents**

Summary Indexed Documents is a Retrieval-Augmented Generation (RAG) method that scores document summaries against a query. The Claude Cookbook guide "Summarization with Claude" (August 7, 2024) credits it with a more efficient way of ranking documents for retrieval, one that uses less context than traditional RAG methods. The guide also reports superior performance on specific tasks, where the method outperforms other RAG methods by consistently ranking the correct document first. That second claim is limited to specific tasks.